CRED, the Indian fintech platform, described its next goal in Anthropic's customer story: "to move toward agentic execution, where developers primarily focus on reviewing pull requests while Claude Code takes on the bulk of coding and testing." Claude Code is Anthropic's command line tool that lets developers delegate coding tasks from their terminal. The statement was a plan, not a result that CRED had already reached.